Three outcomes end a dream in Claude Managed Agents: success, an error, or cancellation. A dream is the asynchronous, research-preview job that reorganizes a memory store using past session transcripts. Success is reported as `completed`, at which point `outputs` holds the new store; an error is reported as `failed`; cancellation is reported as `canceled`. Before reaching one of those terminal states, the job waits in the queue as `pending` and then processes as `running`, while its `usage` figures keep updating. All five values are read from the dream's `status` field.